**What stops a malicious web page or a file in some repo from telling Claude Code to do things I never asked for?**

That attack is called prompt injection: hostile instructions hidden in a file, a web page, or a tool result, written to steer Claude toward actions you didn't request. Claude Code's defenses against it include the permission system and trust verification. Two further checks apply in auto mode, which is the `auto` permission mode. There, a server-side probe scans tool results looking for suspicious content, and a classifier reviews actions. The probe examines what comes back from tools, and the classifier examines the actions themselves.